**Textbook passage: treating eval case text as untrusted data**

An eval for a Claude-powered app consists of input examples, a way to run the app on each, and a way to grade each output. Before grading is designed, the app's owner reads the proposed inputs themselves, because a summary cannot show whether they match what the app really sees. The developer therefore has to display text taken from transcripts, tickets and logs, and that text is untrusted.

The first hazard is execution. If case text is interpolated into an ad-hoc HTML page that the developer wrote, a `<script>` inside a support ticket runs in the reviewer's browser. The `/claude-api build-eval` workflow allows one HTML surface for this content: its report builder, which escapes, sanitizes and sandboxes case text. The other safe choice is markdown.

The second hazard is structural. A markdown review file opens with a table of `id`, `tags`, `expected` and the path of any attached file. One section per case follows, with the input in a fenced block. A case containing its own line of backticks can end that block early, so the fence must be longer than any backtick run in the case:

~~~markdown
| id | tags | expected | file |
|---|---|---|---|
| q-01 | sql | explains the join | |

## q-01

````
Why is this slow?
```
SELECT * FROM orders JOIN items
```
````
~~~

The question holds three-backtick lines, so four backticks enclose it.

With the cases safely on screen, the owner judges whether they are representative, which obvious ones are absent and which don't matter. When the inputs came from production data, the owner also confirms that this exact set may live in the repo.